A parser that always expects JSON can be caught out when `claude-opus-5-6` chooses to call a tool before answering. In that case the response holds a `tool_use` block, whereas the JSON answer would come in a `text` block. Either can arrive when a Claude API request combines the two structured outputs features, strict tool use (`strict: true`) and JSON outputs (`output_config.format`), so read the type of every block before handling it.